**Why is `ant apply` suddenly refusing to run?**

*Our Claude Managed Agents agent is defined in a file that we deploy with `ant apply`. Yesterday someone changed its model with a quick API call, and now the apply won't go through.*

The API call is the cause. When `ant apply` manages an agent and the agent gets updated any other way, the next `ant apply` refuses to run.

For an agent managed this way in Claude Managed Agents (beta), the model change belongs in the agent's file. Write `model` there as an object with the new model's ID and each setting you want to keep, such as `effort`, `speed` or `inference_geo`, because a move to a new model resets any setting left out. Then let `ant apply` make the update instead of an SDK call or a direct request.